**Q: I'd like a single combined list of new prospects and my current accounts. I figured the Common Room plugin's prospect skill is designed to merge those for me. Isn't it?**

It isn't. The Common Room plugin's Prospector usage guide lists conflating object types as a common pitfall and tells Claude: "Never mix ProspectorCompany and Organization results in the same list." `ProspectorCompany` is the type for net-new companies from Common Room's external data graph, and `Organization` is the type for accounts already in the Common Room workspace. The guide stresses that the two have different fields and filter sets. Under that rule, new prospects and current accounts stay in separate lists.